The Verification Portal is where an organization submits a constrained product application to Anthropic's Cyber Verification Program (CVP). Applying there becomes possible once the organization has been approved for a CVP tier. A constrained product is something built on Claude for defensive security work, which customers use without directing the model or seeing its raw output. Approval is granted per offering, so every service or product the organization offers needs an approval of its own.